An operations lead, Tomás, is asked by a colleague whether an AI assistant hooked up to their document-sharing account would see everything in it or only what the person using it is already allowed to see.

For the DocSend connector in the Claude marketplace, which links Dropbox DocSend to Claude, the listing gives a direct answer. The connector lets Claude work with the user's authorized DocSend Spaces, content, links, permissions, and engagement data "while respecting your existing access controls."

Two points follow for Tomás. The scope covers five kinds of things: Spaces, the content in them, links, permissions, and engagement data. The qualifier "authorized" and the statement about access controls mean that Claude works within the access the user already has. Tomás can tell his colleague that the controls already in place in DocSend are respected when Claude uses the connector.